On Monday morning, a research lab's administrator, Dr. Osei, gets a message from a postdoc. Claude Code refuses to work and shows this line:

```
Usage is paused for your organization
```

The postdoc has already restarted the terminal twice and asks whether signing in again or buying credits would help.

The Claude Code error reference gives one step for this message: contact support. It does not route the message to Usage limits or Authentication, the categories that hold messages like `Credit balance is too low` and `Not logged in · Please run /login`. Dr. Osei reaches Anthropic support through support.claude.com, where the article at https://support.claude.com/en/articles/9015913-how-to-get-support covers how to get support.